For months, a brewery's batch-report agent ran its tools on the same computer as its server. Now the developer is moving tool execution to a second computer, and he wonders whether the local address that he has always used still applies.

It doesn't. On a self-hosted Claude Managed Agents server, the address depends on where the worker, the process that runs an agent's built-in tools such as `bash`, is located:

* A worker on the machine that runs the quickstart stack reaches the server at `http://127.0.0.1:8400`.
* A worker on another machine uses the `https` address of the TLS proxy that you put in front of the server.

The brewery's second computer therefore needs the proxy's `https` address. That is the value to pass as `-base-url` to `cma-server-admin bootstrap`, the admin command that creates an environment and its key. The command itself must run on a machine that can reach that address.